A product manager at a real estate listings site is shown a higher score for the Claude-powered description writer. She asks what actually got better, because a number alone tells her little about the text buyers will read.

The final report of an eval hill-climb (`/claude-api hillclimb`, the cycle of running a fixed eval and changing the app) answers her with two or three before/after transcript pairs. Each pair shows the same prompt run under the baseline and under the winning version, placed side by side. She can then see the quality change with her own eyes and doesn't have to take the number on faith. Selection matters: the cases should illustrate the behavior that the changes were targeting. If the edits aimed to stop the writer from omitting room counts, the developer picks prompts where that behavior is visible.